Before accepting an upload, a patent-drafting workbench checks that the document will fit the chosen model. To learn the limits, a teammate wrote a small scraper that pulls numbers out of a web page's HTML table, and it broke when the layout shifted.

Claude Platform provides the Models API for this purpose: it is the programmatic way to query a model's limits and capabilities. Instead of parsing markup meant for human readers, the workbench can ask the Models API about Claude Opus 5.5, whose Claude API model ID is `claude-opus-5-5`, and base its upload check on the answer.

As a point of reference, Claude Opus 5.5 has a 1M-token context window and a 128K-token output limit on the synchronous Messages API. The scraper can be deleted once the check reads from the Models API.